**Comparison: older Pydantic forms and Pydantic v2 in MCP servers**

Pydantic is the library used for input validation in the Python guide of Anthropic's mcp-builder skill, which covers building MCP (Model Context Protocol) servers with the MCP Python SDK. The guide asks for Pydantic v2 forms and names what each one replaces:

| Older form | Pydantic v2 form |
|---|---|
| nested `Config` class | `model_config` |
| `validator` (deprecated) | `field_validator` |
| `dict()` (deprecated) | `model_dump()` |

The guide's key imports match the right-hand column. The Pydantic line is `from pydantic import BaseModel, Field, field_validator, ConfigDict`, and it sits with `from mcp.server.fastmcp import FastMCP`, `from typing import Optional, List, Dict, Any`, `from enum import Enum` and `import httpx`.

**Configuration.** The guide's example tool input model assigns a `ConfigDict` to `model_config`:

```python
model_config = ConfigDict(
    str_strip_whitespace=True,
    validate_assignment=True,
    extra='forbid'
)
```

Here `str_strip_whitespace` removes whitespace from strings automatically, `validate_assignment` applies validation on assignment, and `extra='forbid'` forbids extra fields.

**Validators.** Two requirements accompany `field_validator`, according to the guide: validators need the `@classmethod` decorator, and validator methods need type hints. The example places `@field_validator('email')` on top and `@classmethod` beneath it:

```python
@field_validator('email')
@classmethod
def validate_email(cls, v: str) -> str:
    if not v.strip():
        raise ValueError("Email cannot be empty")
    return v.lower()
```

An empty value raises `ValueError`, and any other value comes back lowercased. The hints `v: str` and `-> str` satisfy the type-hint rule.